**Two different "30 days" on Claude Models on Google Cloud (Google managed)**

The figure of 30 days turns up twice for teams that call Claude through Google Cloud's Agent Platform. One is a requirement and the other is advice, and they involve different settings.

The requirement concerns Covered Models, a group that includes Claude Opus 5.6. These models need 30-day data retention unless you qualify to use them with zero data retention, and your account team is who to ask about qualifying. How you satisfy the requirement depends on the model. For Claude Opus 5.6, you turn on data sharing, which lets Anthropic access your prompts to that model and the responses it returns. For any other Covered Model, you open that model's page from "Anthropic's Claude on Google Cloud models" in Google Cloud's documentation and carry out the steps there to enable it.

The advice concerns your own logs. Agent Platform has a request-response logging service that records prompts and completions, and Anthropic recommends retaining at least the most recent 30 days of them. With those logs you can understand your activity and look into possible misuse. Switching the service on gives neither Google nor Anthropic any access to your content.

Logging and data sharing are separate settings, but both can be changed with a `setPublisherModelConfig` request. When you adjust logging, set `updateMask` to `loggingConfig` in that request so that data sharing stays on.

Data handling for this offering as a whole is governed by Google Cloud, which describes it on the "Agent Platform and zero data retention" page.